**Turning a single tool on or off for a Bedrock agent in Terraform**

Suppose a Managed Agents agent on Amazon Bedrock should not have the `edit` tool, whatever the toolset's default configuration says. The Anthropic Terraform provider handles this with a per-tool Boolean that takes precedence over `default_config`, the configuration applied to all tools in the set. It decides whether Claude has that tool enabled and available. The attribute is `enabled`, which is optional and appears in the `edit`, `bash` and `glob` blocks of `tools.agent_toolset_20260401.configs` on `anthropic_beta_bedrock_agent`.

```terraform
tools = [{
  agent_toolset_20260401 = {
    configs = [{ edit = { enabled = false } }]
  }
}]
```